# Questions about telling a spend cap from a rate limit in the Claude API SDKs

**Why do the two look the same?** A rate limit and a reached monthly spend cap both return a 429 `rate_limit_error`. On the Messages API, the spend-cap response also carries the error code `enforced_spend_limit_reached`. Claude Managed Agents returns this 429 without the code. A spend-cap 429 keeps failing until access resumes, so retries after a 429 need a limit.

**My Ruby `rescue` for the spend cap never runs. Why?** Check the order of the clauses. In the Java, PHP and Ruby SDKs, a class catches its subclasses too. Ruby's `RateLimitError` catches `EnforcedSpendLimitReachedError`, and `RateLimitException` in Java and PHP catches `EnforcedSpendLimitReachedException`. List the spend-cap class above the rate-limit class.

**Which class do I catch in Go?** There are no classes to choose from. The Go SDK defines one error type, `*anthropic.Error`, and you inspect it after `errors.As()` fills a variable. Every error code has a constant of its own.

```go
var apierr *anthropic.Error
if errors.As(err, &apierr) {
	if apierr.ErrorCode() == anthropic.ErrorCodeEnforcedSpendLimitReached {
		// spend cap
	} else if apierr.StatusCode == http.StatusTooManyRequests {
		// any other 429
	}
}
```

**How does Rust express it?** A failed call yields a `CallError`, found in the root of the `anthropic` crate, while `ErrorCode` comes from `anthropic::error`. `CallError::Api(error)` covers every error response, and guards narrow it. Rust takes the first arm that fits, so the code guard sits above the status guard.

```rust
match err {
    CallError::Api(error) if error.error_code() == Some(&ErrorCode::EnforcedSpendLimitReached) => "spend cap",
    CallError::Api(error) if error.kind() == ApiErrorKind::RateLimit => "rate limit",
    CallError::Api(error) if error.is_client_error() => "other 4xx",
    CallError::Api(error) if error.is_server_error() => "5xx",
    _ => "something else",
}
```

A stream that fails after it starts returns a `StreamError` instead, also from the crate's root.